`agent.message` and `agent.thinking` make up the entire set of values for `event_deltas`, the stream parameter that requests live previews in Claude Managed Agents (beta). Any other value returns a 400 error. When a 400 response mentions `event_deltas`, compare what the request sent with those two strings. This Python SDK call passes an accepted value:

```python
with client.beta.sessions.events.stream(
    session.id, event_deltas=["agent.message"]
) as stream:
    for event in stream:
        print(event.type)
```